`phone:master`, a classic Zoom OAuth scope for all sub accounts' Zoom Phone information, covers phone number, device and common area APIs in the Zoom plugin for Claude's scopes reference. Number entries include "List phone numbers", "Update a phone number", "Assign phone numbers", "Add BYOC phone numbers", "Add peering phone numbers", "List BYOC SIP trunks" and "List ported numbers". Device entries include "Update a device", "Delete a device", "Reboot a desk phone" and "List firmware update rules". The list also holds "Generate activation codes for common areas" and "Add a Zoom Room to a Zoom Phone".